Suppose a team wants an agent to inspect a service's code and then propose a fix on GitHub. Claude Managed Agents, currently in beta, splits that job in two. Reading needs a copy of the code in the session sandbox, and making the pull request needs a connection to GitHub's tools. The copy comes from mounting the repository as a `github_repository` session resource. The pull request ability comes from connecting the agent to the GitHub MCP server.